Personal connectors are the tools on a member's own claude.ai account. Claude Tag, which is Claude working in Slack on Team and Enterprise plans, can offer to use them for a task that the same member asked for in a channel or group DM. It does so only after the member allows it, and never for anyone else's request. Outside that case, personal connectors don't do a channel's shared work. The limit also runs the other way: a channel's connections, Claude Tag's own sign-ins, don't follow anyone into a DM.